**Q: Say I don't give Claude a standard code or a phenomenon for my science lesson. What happens then, and will I be able to tell what it picked for me?**

You should be able to. The science reference of Anthropic's `k12-lesson-plan-creation` skill tells Claude to note whether you specified a state code, an NGSS (Next Generation Science Standards) Performance Expectation code such as `MS-LS2-3`, or a topic. It also notes whether you named an anchoring phenomenon or unit context. Where you haven't, Claude draws on calls to the Learning Commons Knowledge Graph, described in the skill's `learning-commons-kg.md` file. Any selections made that way are to be flagged as suggested in Section 1 of the plan, which separates them from what you supplied.